`using Anthropic.Helpers;` is one of three import lines at the top of the Claude API C# SDK streaming pattern built around `MessageContentAggregator`, the type that collects stream events and supplies the final `Message`. The other two lines bring in `Anthropic` and `Anthropic.Models.Messages`. With all three in place, the file goes on to create the aggregator.

```csharp
using Anthropic;
using Anthropic.Helpers;
using Anthropic.Models.Messages;

var aggregator = new MessageContentAggregator();
```